# How to move PHP code from Anthropic SDK 0.1.0 past 0.5.0

Four consecutive releases of the Anthropic PHP SDK (anthropic-sdk-php) after 0.1.0 carried breaking changes, meaning changes that can require edits to existing calling code. Work through them in release order.

1. **Revisit error handling (0.2.0, 2025-08-27).** Errors were renamed to exceptions in this release. Search for `catch` blocks and imports that use the earlier error names and update them.

2. **Rebuild request options (0.3.0, 2025-09-02).** `RequestOptions` switched to builders, so every place that constructs per-request options needs attention. Alongside that break, 0.3.0 exposed streams and pages in the public namespace and added support for the code-execution-2025-08-26 tool.

3. **Handle three breaks at once (0.4.0, 2025-11-24).** The client methods were redesigned, so check each call against the new method. Services and service contracts were exposed. The `toArray()` alias to `__serialize()` was removed, with `toProperties()` as its replacement:

```php
// before 0.4.0
$data = $object->toArray();

// 0.4.0
$data = $object->toProperties();
```

   Raw methods, raw response support and real enums arrived in this version as well.

4. **Fix optional values and property names (0.5.0, 2026-01-30).** The special flag type `omittable` was replaced with plain `null`, so references to that type have to go. All class properties moved to camel casing, which affects each line that reads or writes an SDK property under its earlier spelling.

A project already on 0.3.0 can skip the first two steps, and a project on 0.4.0 only has the fourth. These steps cover the breaking changes up to and including 0.5.0; an upgrade to a later version also means reviewing the releases that followed it.